`limit` and `page` are the two optional query parameters that paginate the Claude API's List Workspaces For Service Account endpoint (`GET /v1/organizations/service_accounts/{service_account_id}/workspaces`). `limit` is a number that sets the results per page; its default is 20, its minimum is 1 and its maximum is 100. `page` is a string holding an opaque cursor, copied from the `next_page` value of a previous response. One exception applies to the page size: with `limit=1`, the first page may hold up to 2 entries.